**Q: I keep seeing function names like `unstable_v2_createSession` in other people's TypeScript agent code. Is there an official sample that shows how these are used?**

Yes. Those names belong to the V2 Session API of the Claude Agent SDK, whose functions carry the `unstable_v2_*` prefix. Anthropic demonstrates them in the hello-world-v2 example of the anthropics/claude-agent-sdk-demos repository. That example covers three functions: `unstable_v2_createSession` opens a session, `unstable_v2_resumeSession` picks an existing session up again by its ID, and `unstable_v2_prompt` asks one question and returns the result directly. When you search the code, the prefix is the quickest way to tell V2 calls apart from the V1 function, which is simply named `query()`.